**Q: So if I run the earnings-analysis skill from Anthropic's financial-services repository, the main thing I get back is a Word document, and the spreadsheet model is an extra. Do I have that right?**

Yes. The skill, part of the earnings-reviewer agent plugin, names a DOCX report of 8-12 pages as its primary deliverable. That report contains 8-12 embedded charts, 1-3 summary tables and a complete sources section with clickable hyperlinks. An XLS model update is listed separately as an optional deliverable for earnings updates, so the skill's specification does not require a spreadsheet alongside the report.